`agent_toolset_20260401` is the only `tools` entry in a minimal Claude Managed Agents agent. This TypeScript example enables the toolset under the `auto` permission policy, where a call can pause for approval, and disables both web tools. A `name` and the model `claude-opus-5-6` complete the definition.

```typescript
const agent = await client.beta.agents.create({
  name: "Coding Assistant",
  model: "claude-opus-5-6",
  tools: [
    {
      type: "agent_toolset_20260401",
      default_config: { enabled: true, permission_policy: { type: "auto" } },
      configs: [
        { name: "web_fetch", enabled: false },
        { name: "web_search", enabled: false },
      ],
    },
  ],
});
```